**Q: How do I stop people from signing in to our org through the Claude Office add-in? What will they see?**

In the Enterprise Admin Console, open the Office Agents page (Organization settings, Products, Office Agents on claude.ai), turn off the "Allow sign-in from the Claude add-in" switch, and select "Save changes". Members of the organization then see "Claude isn't available for your organization here" in Claude for Microsoft 365. The switch covers only your organization. Whether it's on or off, a member who selects "Log in" can still sign in with another paid Claude account or organization. Tenant restrictions block those, but only for traffic through a proxy with TLS inspection.